# How to Send Undocumented Parameters with the Anthropic Java SDK

An undocumented parameter is a header, query parameter or body property for which the Anthropic Java SDK has no dedicated builder method. These steps add one to a Claude API request.

**1. Pick the method for the parameter's location.** The builder of a params class such as `MessageCreateParams` has three: `putAdditionalHeader()`, `putAdditionalQueryParam()` and `putAdditionalBodyProperty()`. In this pattern the first two take string values, and the third takes a `com.anthropic.core.JsonValue`, the SDK's type for a JSON value.

**2. Use the nested builder for nested objects.** A property that belongs inside an object such as `Metadata` goes through `putAdditionalProperty()` on that object's builder.

```java
import com.anthropic.core.JsonValue;
import com.anthropic.models.messages.MessageCreateParams;
import com.anthropic.models.messages.Metadata;
import com.anthropic.models.messages.Model;

Metadata metadata = Metadata.builder()
    .putAdditionalProperty("secretProperty", JsonValue.from("42"))
    .build();

MessageCreateParams params = MessageCreateParams.builder()
    .maxTokens(1024L)
    .addUserMessage("Hello, Claude")
    .model(Model.CLAUDE_OPUS_5_6)
    .putAdditionalHeader("Secret-Header", "42")
    .putAdditionalQueryParam("secret_query_param", "42")
    .putAdditionalBodyProperty("secretProperty", JsonValue.from("42"))
    .metadata(metadata)
    .build();
```

**3. Read the values back if you need them.** After `build()`, call `params._additionalHeaders()`, `params._additionalQueryParams()` or `params._additionalBodyProperties()` for the top-level additions. For the nested one, call `metadata._additionalProperties()`.

**4. Check where the input comes from.** Whatever goes into a `putAdditional` method can take the place of something the client itself sets, a header for instance. When the builder already carries a value under the same name, the SDK can transmit both. Security is the reason to feed these methods trusted input data only.